A product manager keeps approving more safety checks and automatic retries for an automated workflow that quits partway through. She asks whether more patches will eventually solve it.

Magnific's experience before it adopted Claude is a relevant case. In the AI creative platform's own evaluations, its previous agent setup finished only 18% of multi-step tasks fully end to end. Each failure landed on a paying customer: studios lost time and credits and went back to chaining tools by hand.

Magnific wrote guardrails and retries by hand, and these made every addition to the agent more expensive without fixing the failure. Until that gap closed, the company couldn't confidently offer end-to-end agentic work to enterprise customers. It went on to test models side by side in blind evaluations and built Magnific Agent on Claude.